At a hotel chain, a developer rolled the front-desk plugin back with a script. Later an administrator edited the plugin in claude.ai, saved it, and found that staff still had the older build.

This is expected behavior of the Plugins API for Claude Enterprise organizations. A successful `POST /v1/organizations/plugins/{plugin_id}` chooses the served version (the one members receive) and sets the pin through the API, holding the plugin on that version. From then on, saves in claude.ai do not change the served version.

Two events end that condition: someone chooses a version in claude.ai, or a publish into the plugin goes through. The administrator can get the edit to staff by choosing that version in claude.ai rather than saving again. In both cases the plugin remains pinned.